**Q: Which Claude API features can I combine with schema-constrained JSON? I need batches, streaming and citations.**

Two of your three are fine. Structured outputs, which hold Claude's response to a JSON schema, work with the Batches API, streaming, token counting and extended thinking.

Citations are the problem: a request that combines citations with structured outputs returns a 400 error. Message prefilling is also incompatible with structured outputs.

Web search is a related case. On Claude Opus 5.6 and Claude Sonnet 5.6, web search works together with structured outputs, but the JSON that comes back carries no citations. If your design depends on cited answers, plan for those requests to run without structured outputs.